Release engineer Tariq asks Claude in Slack to kick off a deployment workflow, and Claude reports a 403:

```
repository_dispatch is not permitted for this session type.
```

His first thought is to ask an admin to grant the repository again. That would be chasing the wrong problem. In Claude Tag, a 403 that names a GitHub Actions operation, as this one does, is a different error from a repository access failure, and it says nothing about repository access.

The usual access checks are for other symptoms: the reply "That environment or repo isn't configured for Claude Code", or a 403 that names no Actions operation. Those checks cover the **Connected** status, the channel's **Claude's access** table, and the **Read-only** mark. For Tariq's error, the relevant topic is what Claude can do with GitHub Actions.